`misc/metaprompt.ipynb` is the notebook in the `anthropics/claude-cookbooks` repository that contains the Claude Cookbook's metaprompt recipe. A developer can use it to have Claude write a first draft of a ticket classification prompt, the prompt that presents a support request and asks for its summary and intent. The notebook opens in Google Colab at https://colab.research.google.com/github/anthropics/claude-cookbooks/blob/main/misc/metaprompt.ipynb.